Maintenance history, in the breakdown-diagnosis skill of Claude for Manufacturing, means what has broken before, what fixed it, and what has been replaced recently. The skill weights recency and symptom similarity together here. A part replaced last week matters to this week's failure in a way a five-year-old record does not, since it may be the cause or may have been installed wrong. For a new asset with no history, Claude falls back to the manual and to sibling assets of the same model, and states which it used.